**Why are nested nodes empty when my schema references itself?**

*I model a tree with structured outputs on Claude Fable 5.2. A property points back at the whole schema like this. The Claude API takes it, but the nested data is junk or blank.*

```json
{ "$ref": "#" }
```

That is a reference to the root schema, and acceptance doesn't mean it works. On Claude Mythos Preview and models numbered 5.5 or lower, the API allows `"$ref": "#"` outside `$defs` and `definitions`, yet Claude is unable to nest a value at that position. What comes back there is an empty or invalid value. No error is raised, so a successful request tells you nothing about whether the nesting was filled in.